# Four misconceptions about offering Enterprise Frontier Safeguards as a platform

A platform here is a company that serves Claude to end customers through Claude Platform. Each customer has a user profile, and the platform can mark a profile to state that the customer is eligible for Enterprise Frontier Safeguards (EFS).

**"A marked customer still has to verify with Anthropic through a link."** Anthropic accepts the platform's mark as a substitute for its own verification. On Claude Platform, no EFS verification link is created for that customer or sent to them. The Claude Console might show a Verification Portal link (https://portal.anthropic.com) as a profile is added or marked, but the platform doesn't need it.

**"Every platform marks its customers."** Some don't. Where Anthropic has said that a platform's customers apply directly, the platform gets no eligibility list and places no marks. Each of those customers must hold a bucket and key of their own, and reviews their own Safety Cases.

**"Zero data retention is EFS under another name, since the mark is the same."** An eligible customer can get zero data retention (ZDR) instead of EFS, and the mark is indeed shared. ZDR nonetheless has separate terms and a separate workspace. On a platform whose customers apply to Anthropic directly, end customers apply for ZDR through a process of its own.

**"Once a customer has EFS, the people they serve have it too."** If a customer serves Claude onward to their own customers, the onboarding steps can give EFS only to that customer's internal use. An eligible customer who wants it tells the platform which requests are internal. Those requests go through a workspace with EFS on, under a user profile that onboarding set up for internal use alone.